**A refused start or a later failure from a limit that isn't published**

Not every limit on workflows in Claude Managed Agents (beta) is listed. A workflow, the program that an agent writes to coordinate other agents, can hit one of the unlisted limits at two moments. Caught at the start, it is refused: the client receives a `workflow_run.error` and there is no run. Caught after the run is under way, it again produces a `workflow_run.error`, and the error that the run can then end with is `unknown_error`.